**Freshly copied skills are missing on the first prompt**

An IT administrator, Kwame, has a startup script that copies the company's skills into `.claude/skills/` whenever Claude Code launches. The files land on disk, yet developers report that a new skill is sometimes absent when they send their first prompt.

His script runs as a SessionStart hook, which fires when a session starts or resumes. Claude Code normally discovers skills before those hooks finish, so files written into `~/.claude/skills/` or `.claude/skills/` can be missed.

Returning the boolean `reloadSkills` solves it. With the value `true`, Claude Code re-scans the skill and command directories once the SessionStart hooks complete, which makes the installed skills available in that same session. Kwame ends his script with this line:

```bash
echo '{"hookSpecificOutput": {"hookEventName": "SessionStart", "reloadSkills": true}}'
```

The value is the JSON boolean `true`, written without quotes.